The treasurer of a community theater keeps ticket sales in a workbook full of formulas. He asks a volunteer developer whether an agent could update that workbook without wiping out the formulas, and perhaps also build a new one for next season.

Both requests match what the xlsx skill offers in the Excel demo agent, a Claude Agent SDK demo found in `excel-demo/agent` of the anthropics/claude-agent-sdk-demos repository. The skill, a set of files in `.claude/skills/xlsx/`, provides five capabilities:

- Creating new spreadsheets with formulas and formatting
- Reading and analyzing spreadsheet data
- Modifying existing spreadsheets while preserving formulas
- Data analysis and visualization
- Formula recalculation using LibreOffice

The third item answers the treasurer's worry about his existing workbook, and the first covers the new season's file. The volunteer can start from this demo.